**Q: Zoom Meeting SDK on Electron: what do people actually use raw data for?**

The Raw Data Pattern page for the Electron Meeting SDK, part of the partner-built Zoom plugin for Claude in the anthropics/knowledge-work-plugins repository, lists three typical use cases for raw data flows, meaning flows that handle the frames or samples of meeting streams. The first is local AI processing, the second is quality monitoring, and the third is compliance capture. These are presented as typical uses of the pattern. The same page also describes raw data flows as advanced and requiring hardening, and that warning is stated for raw data flows generally, whichever of the three purposes you have in mind.